**`CLAUDE_CODE_USE_POWERSHELL_TOOL`**

`CLAUDE_CODE_USE_POWERSHELL_TOOL` switches Claude Code's PowerShell tool on or off on Windows machines where Git for Windows is installed. In that setup the PowerShell tool is available alongside the Bash tool. For claude.ai and Console accounts it is on by default. Sessions on Amazon Bedrock, Google Cloud's Agent Platform, and Microsoft Foundry enable it with:

```
CLAUDE_CODE_USE_POWERSHELL_TOOL=1
```

A value of `0` turns the tool off.